**Classifying a worker before the work begins**

Anthropic's claude-for-legal GitHub repository includes an employment-legal plugin, and one of its skills, worker-classification, sorts a proposed worker engagement into one of four categories: employee, independent contractor (IC), temp or vendor. It runs the classification tests that apply in the relevant jurisdiction and flags misclassification gaps, meaning places where the intended arrangement and the arrangement that the facts support come apart. The skill is for prospective use only. Anyone with an existing relationship is directed to consult counsel.

The skill explains this timing with a single claim: "The most expensive classification decision is the one nobody made consciously." In the pattern it describes, someone asks for "a contractor", the engagement starts, and two years later the facts look like employment. Walking the tests before the start date is the skill's answer to that pattern.

Two limits define what the skill does. The first concerns legal content. The skill says that it teaches the reasoning pattern and does not state the law, so each test formulation, statutory citation, threshold and carve-out has to come from current research for the applicable jurisdiction.

The second limit is a hard gate that enforces the prospective-only rule. Before Step 1 intake, the stage where the facts of the arrangement are gathered, the skill tells Claude to ask whether the work has already started. An engagement that exists in any form, for any duration, means that Claude is to stop, output a block headed "Out of scope — existing arrangement" and wait for a response. When the work has not begun, Claude is told to proceed to load context.